**Fewer sessions came back than exist**

An inventory script that makes a single list request may count only part of its Claude Managed Agents (beta) sessions, because the listing arrives in pages. The script has to keep requesting until the API signals the end. That signal is a `null` in the `next_page` field of the `GET /v1/sessions` response. Any other value is a cursor to supply as `page` on the next call. To control how many sessions each response holds, set the `limit` query parameter.